A team may already handle sign-offs in a ticketing, workflow or approval platform and want its agent linked to that system. Another may want an interaction shaped around its own domain, such as a deployment checklist or an interface for code review. In the Claude Agent SDK, both the external approval integration and the tailored interaction are built as custom tools.